**Frequently asked questions: security and compliance features of Claude Enterprise**

*Where are Anthropic's certifications published?*
The Anthropic Trust Center holds them. It provides the SOC 2 Type II and CSA STAR certifications, penetration test (pen test) reports and compliance documentation.

*Does Anthropic have an Enterprise option for healthcare?*
Yes. Anthropic offers HIPAA-ready Enterprise plans, which cover HIPAA compliance capabilities and healthcare configuration. HIPAA is the US law on health information.

*How does an organization get a Business Associate Agreement?*
A Business Associate Agreement (BAA) is a contract between the organization and Anthropic. The organization requests it from Anthropic and then executes it.

*What retention periods can be set?*
With Custom Data Retention Controls, a Claude Enterprise administrator configures a retention window anywhere from 30 days to indefinite. The range begins at 30 days.

*Can records be reached programmatically?*
The Compliance API exists for this purpose. It offers programmatic access for DLP, short for data loss prevention, as well as eDiscovery and regulatory needs. Retained conversations are exportable through the Compliance API, and it also supplies activity logging for security monitoring.

*How do the Trust Center and the Compliance API differ?*
The Trust Center supplies certifications, test reports and documents about Anthropic's security and compliance. The Compliance API gives an organization access to its own conversations and activity records in Claude Enterprise.

*Is organization data used for training?*
By default, a Claude Enterprise organization's data is not used to train Claude models.